Three assumptions, the ones a startup's design leans on most heavily, are the focus of a check run on a solution concept. Claude is shown the concept and asked to name them. The founder then asks Claude about the conditions each assumption needs in order to hold and about the consequences should any single one fail. This exercise is set out in the Idea stage chapter of the Founder's Playbook, Anthropic's guide to building an AI-native startup.